Data breaches, access control failures and third-party vulnerabilities are classed as Security risks in Anthropic's Operations plugin. Customer impact, public perception and partner relationships belong to the Reputational category, and market changes, competitive threats and technology shifts are filed as Strategic. The classification is part of a six-category scheme in the plugin's risk-assessment skill, which Anthropic publishes in the GitHub repository anthropics/knowledge-work-plugins.